**I've listed my own agents for workflows in Claude Managed Agents and want `inline_agents` off. Is it off unless I ask for it?**

No, it is on unless you turn it off. In a `multiagent_20261001` config, an enabled `workflows` member and an enabled `subagents` member each take an optional `inline_agents` setting. Its value is `{"type": "enabled"}` or `{"type": "disabled"}`, and the default is enabled.

```json
"multiagent": {
  "type": "multiagent_20261001",
  "workflows": {
    "type": "enabled",
    "predefined_agents": ["agent_abc123"],
    "inline_agents": { "type": "disabled" }
  }
}
```

Keep at least one entry in `predefined_agents`, the list of existing agents, when you do this. Disabling `inline_agents` while that list is empty returns a 400. The setting is part of the agent definition in the Managed Agents beta (`anthropic-beta: managed-agents-2026-04-01`).